**I treat `workflow_run.created` as "the run is executing now" and start my timer there. The durations look too long. Am I wrong about what that event means?**

Yes, creation and execution are separate moments for a dynamic workflow run in Claude Managed Agents (beta). The event that says the run is running is `workflow_run.status_running`. The server sends it when the run begins to execute, and that can be a while after `workflow_run.created`. Start your timer on the first `workflow_run.status_running` with the matching `workflow_run_id`.

Don't assume it is the first status event, either. A run that is idle (paused) from the start might get `workflow_run.status_idle` before any `workflow_run.status_running`, so let your state tracking move from created straight to idle.